During setup, an office manager was asked for the plant's labor rate and did not know it, so a stand-in figure was recorded along with the assumption behind it. Now a quote is due and she wonders whether it can go ahead. In the Claude for Manufacturing plugin, that stand-in is a marked placeholder: a rate recorded at onboarding with its assumption because the person answering did not know. The quote-build skill tells Claude to price on it, and to label every line it touches, plus the sheet itself, "placeholder rate — not confirmed". The reasoning is that the plant supplied the figure and has seen it, so it is the plant's own number until the real one arrives. Her quote gets built, with the label visible wherever the stand-in was used.